Getting from an observed phase 2 delta to the observed phase 3 result passes through four intermediate points: a selection (winner's-curse) correction, haircuts, retention, and the true phase 3 effect. Laid out as a series of bars, this sequence both starts the report's narrative and sets the order in which its stages are discussed. The report style guide of clinical-trial-forecast, Anthropic's skill for estimating a registered trial's probability of success, calls it the effect waterfall.